A steering `user.message` nudges the direction of an in-progress outcome (a rubric-graded goal) in Claude Managed Agents (beta), and sending one is optional. Two states reject it with a 400: a session waiting on the client at `stop_reason: requires_action`, and a session paused at its budget with `budget_reached`. Both accept only settle events. Async tools relax one of these cases, as the steering `user.message` is then usually accepted at `requires_action`. That exception covers `requires_action` only.